Finding, viewing and closing reconciliation gaps in TRES Finance from Claude Code is handled by a dedicated skill. A reconciliation gap is a mismatch between what the ledger holds and what is on-chain. The skill requires the TRES Finance MCP connector, which supplies the gap data. It ships inside the official TRES Finance plugin, whose scope is blockchain accounting workflows, ledger management and transaction analysis, and which is found in the GitHub repository `anthropics/claude-plugins-community`. The skill is named `tres-recon-gaps`.